**With clinical-note-extract's batch runner, my understanding is that a code repeated across many notes is looked up only once, and that the per-note isolation still holds. Have I got both right?**

Both are right. In clinical-note-extract, a skill in Anthropic's experimental Claude for Healthcare plugin, validation costs one connector call per distinct code, not per occurrence.

The runner for larger corpora is invoked like this:

```
bun <skill-dir>/scripts/batch.ts <notes-dir> <schema.json> [out.jsonl]
```

It reads files in trusted code, which is not model-steered, and spawns one tool-disabled process per note. The skill's README describes this as the same security posture as the no-tools worker subagent, without the orchestrator-context ceiling that limits the workflow path to a few dozen notes per call.